"Confirm Required Credentials" is step 2 of the Meeting SDK macOS 5-Minute Preflight Runbook in the partner-built Zoom plugin (anthropics/knowledge-work-plugins). It lists what a Zoom Meeting SDK macOS integration needs: the Meeting SDK app credentials, which are a Client ID and Secret; a Meeting SDK signature/JWT generated by the backend; and the meeting identifiers, `meetingNumber` and password. A ZAK is also listed, for host start flows when needed.